A front-end engineer at a travel company watches shoppers stare at a loading wheel each time the booking assistant builds an itinerary. She cannot change the model, but she wants something on screen sooner.

Anthropic's "A guide to the anatomy of effective commerce agents" (Ali Shazal and Matthew Koen, September 2, 2026) calls this perceived latency, the time a user feels until the screen does something. It gives two techniques that shorten it without touching the model, and the first is streaming UI components as they form. A rendered commerce response is typically 500–700 output tokens, which without streaming means five or more seconds of a spinner.

The itinerary comes from a presentation tool, a UI component the model calls as a tool, such as `present_itinerary`. She should send each parameter of that call to the client as it streams and render the page progressively.